"Assume the answer exists somewhere" is a pacing rule in the `cold-start-interview` skill of the law-student plugin in anthropics/claude-for-legal. When a question asks for information that is probably already written down, Claude is to prompt for a link or a paste before asking the user to type it from memory. For anything longer than a sentence, the default ask is "Paste a link or a doc, or give me the short version."